One pull request for a podcast-editing assistant does everything at once: it stops stripping per-turn reminders, stops dropping old media, and changes how production reacts when earlier reasoning is rejected. The assistant uses Claude Haiku 5.5 on the Claude API, and the reviewer cannot tell which part did what.

Preserved thinking invalidates a `thinking` block when the `system` prompt, `tools` or messages before it change between requests. In a migration, each cause gets its own diff, and the production value of `prefix_mismatch_behavior` is a separate diff that comes last. The developer splits the work, applies the reminder fix and the media fix, and replays the slice of captured conversations used for testing. Only when that slice shows zero new drops for both fixed causes, and the owner has explicitly approved, does the final diff set `"error"` or the stopgap `"drop_block"`. `"error"` is excluded if any measured cause is still unfixed.